**Is there a beginner course for building on Claude's API, and what's in it?**

*I've only used Claude through the chat app. Now I want to build something of my own, maybe an agent. Does Anthropic have a structured course, and how is it laid out?*

Claude Academy has a course called Claude Platform 101. Its lessons are sorted under five headings, in this order: "What is the Claude Platform?", "Teaching your agent", "Extending your agent", "Managed Agents" and "Building with Claude Code". After those five groups comes a quiz. The first group includes a lesson on your first API call, and the three middle groups are about agents, which matches what you want to build.